Take a workload of 10 million input tokens and 1 million output tokens on Claude Opus 5. At the base rates of $5 per million input tokens and $25 per million output tokens, the bill is $50 plus $25, or $75. The same token counts can cost $37.50 instead, since both the input and the output price can be cut in half. That 50% reduction applies to requests sent through the Batch API.